**Building a model dropdown for a chat tool on the Claude API. What's the full list for compaction with preserved thinking?**

Nine models support it on the Claude API, in beta, through the Messages API:

- Claude Fable 5.2 and Claude Fable 5.1
- Claude Mythos 5.2 and Claude Mythos 5.1
- Claude Opus 5.6 and Claude Opus 5.5
- Claude Sonnet 5.6 and Claude Sonnet 5.5
- Claude Haiku 5.5

The feature lets the API replace older messages with a summary while thinking blocks in the turns you keep can remain valid. Requests need the `compact-2026-09-04` beta header. This list is for the Claude API, so don't reuse it for Amazon Bedrock, Claude Platform on AWS or Microsoft Foundry (hosted on Azure), which support fewer models.